All winter, a ski-resort information bot has answered guests through the Claude API. Its developer wants to know whether Anthropic ever keeps a conversation longer than normal and how she would find out, and she was about to schedule a monthly email asking exactly that.

If her organization has Access Transparency enabled, the answer is already logged. Anthropic preserves specific content beyond the standard retention window only in rare cases, for example when a safety review confirms severely harmful content that must be retained for an ongoing investigation. Preservation is a logged, customer-visible action: each one writes a `cmek_preserve` activity to the Compliance API Activity Feed.

She can request `https://api.anthropic.com/v1/compliance/activities` with `activity_types[]=cmek_preserve` and read `reason_code` on whatever comes back. Access Transparency is available to eligible customers, and her Anthropic account representative can confirm whether it is on.